A developer at a design consultancy on Claude Enterprise gets two requests in one morning. The managing partner wants to glance at adoption trends now and then. An internal reviewer wants to trace exactly which actions one account took in Claude. He considers writing one tool on the Claude Enterprise Analytics API for both.

Neither request calls for it. The partner wants to view engagement and adoption data in the product, and the Analytics dashboard in claude.ai, at claude.ai/analytics/activity, does that without code. The API is the programmatic route to such data.

The reviewer's request is a governance and auditing use case, which belongs to the Compliance API. It covers individual user actions, raw activity events, and conversation content. The Claude Enterprise Analytics API instead gives metrics such as per-user daily activity and organization-level active users. He sends the partner the dashboard link and builds the reviewer's tool on the Compliance API.